The outside-counsel briefing request in the international-expansion skill of Anthropic's employment-legal plugin has 13 items. In order, they are entity and engagement structure, employment contract requirements, termination, mandatory benefits and employer contributions, restrictive covenants, employee representation, data protection, work authorization, industry-specific rules, contractor/independent-contractor risk, equity/incentive compensation, and Day 1 compliance. The thirteenth asks for the top 2-3 things that surprise US companies hiring in the country for the first time, including what has changed recently.